Brand voice enforcement is one of the integrations described in the `discover-brand` skill of Tribe AI's Brand Voice plugin for Claude Cowork. The skill says of it: "Once guidelines are generated from discovery, enforcement uses them automatically." Discovery here means the search of connected enterprise platforms for brand materials, and the condition is that guidelines have already been generated from its results.